Install names and directories keep the two installs apart in a certificate option change on a Claude Enterprise MCP tunnel. The second install gets another install name, which goes into each step and command for that install, and its work happens in a new directory so that the first install's files aren't overwritten. When the first install is removed, whether early or at the end, the removal uses the first install's own name and directory.